Deleting an SSH remote session in Claude Desktop can also delete its working folder on the host. From version 19.28495.1, when the folder was created by the host's `WorktreeCreate` hook, a user's deletion of the session triggers a second host-side hook that is able to remove the folder. That second hook is `WorktreeRemove`. Claude Desktop skips it when the folder is a Git worktree holding changes that haven't been committed.